**Q: Say a teacher asks for a task to be reworded after the worksheets are already made. Under the k12-lesson-differentiation skill, does Claude just edit the worksheet directly?**

Not as the first step. Anthropic's k12-lesson-differentiation skill says every later content change goes into `differentiation.json` first, the file that holds the content of the teacher plan and the three tier documents. The skill also tells Claude never to re-type lesson content into a document from memory, since every document is made from that file. For the reworded task, Claude would update the text in `differentiation.json`, and the documents would follow from the changed file.